A single builder role in place of separate backend, frontend and database roles, with agents filling the gaps, was one plan described in an Anthropic customer case study. Alongside it stood a near-term target of 90% autonomous coding, with the entire pull-request review process counted in. The case study presents these as a plan and a goal of Mercado Libre, which had rolled out Claude Code across its engineering organization.